**I want to ask Claude Code about lines 5 through 10 of one file in VS Code, not the whole thing. Is there a shortcut for that?**

There is. Select those lines in the editor, then press `Option+K` on Mac or `Alt+K` on Windows and Linux. The Claude Code VS Code extension inserts a reference made of the file name and the line range. For lines 5 to 10 of `app.ts`, it looks like this:

```
@app.ts#5-10
```

With the reference in your prompt, write your question about those lines and send the message.